Whether a company is hiring, has received funding, or is growing its headcount can serve as a signal when looking for sales leads. Company data and job postings are the two places from which Claude users can have such signals surfaced. The connector that does this is Apollo.io, listed in the Claude marketplace for Apollo's B2B sales platform.